`user_profile_id` is the only path parameter of the Claude API's Get User Profile endpoint, `GET /v1/user_profiles/{user_profile_id}`. It is a string, and it names the user profile to retrieve. A user profile is a record of an entity that a platform serves through the API. Profile IDs take the form `uprof_...`, as in this request path:

```
GET /v1/user_profiles/uprof_011CZkZCu8hGbp5mYRQgUmz9
```